Marisol directs a small animal rescue and already uses Claude for everyday writing. Gifts and bank deposits take up much of her week, and she wonders whether that work could happen in the same chat window.

The Claude marketplace lists a plugin called Chariot, at claude.com/marketplace/plugins/chariot, that covers this kind of work. Its tagline reads "Manage your nonprofit's DAF donations and deposits," and its description says a nonprofit can manage its gift processing directly from Claude. To set it up, Marisol would open the listing, choose Add to Claude, and connect her organization's Chariot account. From then on she could work with donations and deposits inside a Claude conversation.